Launch week at an insurance brokerage went well: nearly everyone opened Claude after the kickoff demo. A month on, the training coordinator suspects that most people tried it once and drifted back to old habits. Claude Enterprise analytics has a signal for this, members returning week over week. It is a breadth signal, one that measures whether usage is taking hold, and it shows whether members come back or try Claude once and stop. When it is low, the place to look is onboarding and expectations. The coordinator goes back to the kickoff and asks what that first session promised, then compares it with what brokers met when they sat down to work. He treats the number as a pointer to where to look and doesn't set it as a quota.